**Rosters and workflow runs: intended use (Claude Managed Agents, beta)**

A roster (the subagents a coordinator may delegate to) and a dynamic workflow run both exist for work that splits into independent pieces. Neither is meant for redoing or grading a single answer. An agent that takes questions or problems one at a time, such as Q&A over documents, a tutoring solver or a support agent, works out each answer itself, with no extra solvers, checkers, voters or auditors. If a user explicitly asks for a checker, it can be built, with a statement of what it adds to the cost of every answer.